Choosing between a self-hosted and a cloud environment for a scheduled deployment in Claude Managed Agents (beta) decides which resources its cron-triggered sessions can have. If the runs need attached files or a GitHub repository, the environment must be a cloud one, because `file` and `github_repository` resources require it. Self-hosted targets do support memory stores: with an SDK worker, which is required, the deployment may attach a `memory_store` resource.